A warehouse safety trainer is planning an onboarding deck that needs a photo of the loading dock, a sound clip, a process diagram for reporting incidents, a chart of monthly figures and a shift table. She wants to check that a Claude add-on handles more than bullet points.

The Zoho Show plugin for Claude lists tools for each kind of content. Two are named for slide media, and three for structured content:

```
createSdkPresentationSlideAudio
createSdkPresentationSlidePicture
createSdkPresentationSlideStructuredChart
createSdkPresentationSlideStructuredFlowchart
createSdkPresentationSlideStructuredTable
```

Audio and Picture match her sound clip and photo, while StructuredFlowchart, StructuredChart and StructuredTable match the diagram, chart and table. According to the plugin's marketplace listing, she builds the deck by describing what she needs in the chat.